# Incident write-up: the agent that stopped opening pages

**Setup.** A Python service runs `claude-opus-5-6` with the browser toolset, which is in beta in the Python and TypeScript SDKs. `MyBrowser` is the team's driver, a subclass of `BetaAbstractBrowserToolset20260801` that operates the browser through its own `backend` object.

**Symptom.** After a deploy, no `navigate` call to a URL succeeded, even for approved hosts.

**Cause.** The service looked up its URL policy by name. A URL policy is the function that vets each URL before the driver's `navigate` runs. The deploy renamed a key, so the lookup returned `None`:

```python
browser = MyBrowser(backend, url_policy=policies.get(name))
```

Given `url_policy=None`, the SDK refuses every `navigate` to a URL. This is deliberate, so that an empty value read from configuration can't leave URLs unchecked by accident.

**Rejected fix.** One engineer proposed dropping the argument when the lookup fails. That reverses the outcome: with no policy passed, the SDK checks no URL, and the API doesn't filter the URLs Claude opens. TypeScript has the same split, where `urlPolicy: null` refuses and `undefined` counts as not passing the option.

**Adopted fix.** The driver now receives the function directly at construction. `is_allowed` is the team's own host and scheme check.

```python
from anthropic.tools import ToolError
from anthropic.tools.browser import BetaURLContext


def url_policy(context: BetaURLContext, url: str) -> None:
    if not is_allowed(url):
        raise ToolError(f"blocked: {url} is not on an allowed host")


browser = MyBrowser(backend, url_policy=url_policy)
```

The SDK passes two arguments, the call's context and the URL exactly as Claude wrote it. A policy that returns nothing lets the navigation proceed. One that raises `ToolError` stops `navigate` from running, and Claude reads the error's message.